**Getting a 400 with `response_format` set to `json_object`. OpenAI SDK, Claude base URL. Why?**

That format type is rejected. In Claude's OpenAI SDK compatibility layer, the layer through which official OpenAI SDKs call the Claude API, `response_format` has a single accepted form: `json_schema` with `strict: true`. A request that chooses `json_object` fails with a 400 error, and so does one that chooses `text`. To get JSON through this field, write a schema describing the output you want, select `json_schema`, and set `strict` to `true`.